**Code that assumes every response runs to the end**

Not every Claude API response runs its full course, so a handler written only for complete responses leaves a case uncovered. For applications using Claude's thinking feature, the platform has documented handling for responses that stop early. A developer finds it together with the rules on block position, streaming and model availability for one particular kind of block. That kind is the progress update, which only supporting models write.